**Troubleshooting: RAG search misses chunks that contain an exact ID**

**Symptom.** A retrieval-augmented generation (RAG) pipeline, which looks up relevant text chunks before answering, receives a question about a specific identifier such as the incident ID "INC-2023-Q4-011". The ID appears several times in the relevant parts of the document, yet the retrieved text includes material that only looks related and lacks the needed information.

The Claude Academy course "Claude with Amazon Bedrock" demonstrates this failure. The parts of the document that the query should have found were Cybersecurity and Software Engineering. Semantic search returned Cybersecurity and Financial Analysis instead, so one correct result was missing and an unrelated one was present.

**Cause.** Semantic search concentrates on meaning rather than on exact text matches. A passage can therefore seem similar to the question without containing the term that the user typed. For this reason semantic search on its own does not always return the best results, and exact keyword matches can slip past it.

**Fix.** Add lexical search, meaning classic text search for exact keywords, alongside the semantic search. BM25 (Best Match 25) is a popular algorithm for this job in RAG pipelines and is the one that the course uses when precise keyword matching is needed.

**Check.** Run the failing query through BM25. It ranks text that contains the exact incident ID above text that is semantically related but lacks the ID. In the course's example, BM25 surfaced Software Engineering and Cybersecurity, which actually discuss the incident, and not Financial Analysis.